Priya leads a payments team whose mobile app keeps breaking when the backend group changes an endpoint. She already uses Pact to check that the two sides agree, and she wants help inside Claude with that whole workflow. Swagger Contract Testing, a plugin in the Claude marketplace, is described as an expert assistant for PactFlow and Pact contract testing. Its listed scope covers consumer-driven contracts, provider verification, can-i-deploy, BDCT (Bi-Directional Contract Testing), the Drift CLI and OpenAPI spec parsing. It also includes specialized agents for reviewing and generating pact tests, which fits her need to both check old tests and write new ones. Priya can find it at claude.com/marketplace/plugins/swagger-contract-testing, where the listing has an "Add to Claude" link.